**Reading and writing shared state from actions, listeners and components**

Whether code in the Claude Agent SDK email agent demo runs as an action, a listener or a component's backend logic, an undated design proposal gives it the same two asynchronous calls for stored UI state. A read may come back as `null`, and a write returns `Promise<void>`. This TypeScript sketch follows the proposed signatures:

```typescript
async function ensureCalendar(context: ListenerContext) {
  const state = await context.uiState.get<MeetingCalendarState>("meeting_calendar");
  if (state === null) {
    await context.uiState.set("meeting_calendar", { events: [] });
  }
}
```

The function body would look the same with `ActionContext` or `ComponentContext`, because all three expose the object named `uiState`.